Detailed formatting prompts spell out which Markdown Claude may use. The sample version for current Claude models reserves Markdown primarily for `inline code`, code blocks and simple headings (## and ###), and it tells Claude to avoid **bold** and *italics*. Lists are permitted in two cases only: the items are truly discrete and a list is the best format, or the user explicitly asks for a list or ranking. Depending on the model, these limits can suppress structure the content needs.